Priya teaches online language courses and wants to see how visitors move from her course page toward enrolment. Her site's traffic is in Savri, a web analytics platform, and she asks whether Claude can set up and report on that sequence of steps, which analytics tools call a funnel.

Funnels get four tools in the Savri Claude Connector:

```
savri_list_funnels
savri_create_funnel
savri_delete_funnel
savri_get_funnel_stats
```

To build the enrolment funnel from chat, the relevant tool is `savri_create_funnel`, and `savri_get_funnel_stats` reads its statistics. `savri_list_funnels` shows which funnels exist, and `savri_delete_funnel` removes one she no longer needs. These four are part of the connector's 15 tools. According to Savri, read and write scopes are granted separately at consent time, and Claude works only with sites Priya already has access to in Savri.